**Q: I want friendly end-user text for each way a dynamic workflow run can fail in Claude Managed Agents. What values do I map?**

When `workflow_run.status_ended` has `result.type` `"error"`, `result.error.type` currently takes four values in the Managed Agents beta:

- `timeout_error`: the run's lifetime passed.
- `thread_limit_error`: the run went over its thread limit.
- `program_error`: the workflow failed.
- `unknown_error`: the server couldn't continue the run, the run exceeded one of the server's further limits on a workflow, or the session terminated on an unrecoverable error.

Since `unknown_error` covers three causes, keep its wording general. Add a generic failure message as well, because new values can appear. An unrecognized value still arrives with `result.type` equal to `"error"`, so the run should be shown as failed.